# Briefing for a new teammate: where Claude Fable 5.2 runs and what it takes to use it

You asked what has to be in place before your first request to Claude Fable 5.2. There are four things to know.

First, pick a platform. Claude Fable 5.2 is available on six:

- the Claude API
- Amazon Bedrock, through `bedrock-runtime`
- Claude Platform on AWS
- Claude Models on Google Cloud (Anthropic managed)
- Claude Models on Google Cloud (Google managed)
- Microsoft Foundry

Second, on the Claude API you don't have to apply for anything to use `claude-fable-5-2`. Approval matters for its sibling, `claude-mythos-5-2`, which Anthropic restricts to organizations verified through its verification programs (the Cyber Verification Program is one). The route to Claude Mythos 5.2 is an application to the program that fits the use case, or a conversation with the Anthropic account team.

Third, confirm the retention setting of your organization or workspace. Both 5.2 models are Covered Models, which require 30-day data retention, as Claude Fable 5.1 and Claude Mythos 5.1 do. Without it, a Claude API request fails. Organizations under legacy zero data retention (Legacy ZDR) can't use the models unless Anthropic expressly authorizes it, and they should either contact their account team or configure retention workspace by workspace.

Fourth, learn the numbers. Either model gives you a 1M token context window by default and as many as 128k output tokens in one request. A million input tokens cost $8 USD, a million output tokens cost $40 USD, and a million tokens read from the prompt cache cost $0.20 USD. The matching prices on Claude Fable 5.1 and Claude Mythos 5.1 are $10, $50 and $0.25.